Notes from earlier repair jobs are missing from `/mnt/memory/` on a bike-share operator's maintenance agent. The agent's tools run on the operator's servers, where the `ant` command-line worker picks up jobs.

That worker does not mount memory stores. In Claude Managed Agents (beta), a `memory_store` resource reaches the sandbox differently by environment type. For `cloud`, Anthropic provides a live FUSE mount at `/mnt/memory/<name>/`. For `self_hosted`, the job falls to `EnvironmentWorker`, the SDK helper that polls for work and executes tools. It downloads each store to `/mnt/memory/<store-name>/` and syncs the copy on an interval.

The operator should switch to `EnvironmentWorker` in Python, TypeScript or Go. The C#, Java, PHP, Ruby and Rust SDKs lack this support. Self-hosted sessions on Claude Platform on AWS or on Claude Models on Google Cloud (Anthropic managed) cannot use memory stores at all.